Tenants will report leaky taps through an apartment-maintenance portal after logging in with Claude. The portal's developer has found two addresses that both seem to accept login details and can't tell which to use.

Both are valid routes in signing in with Claude (currently in beta).

With a standard authorization request, parameters such as `scope` and `nonce` go in the query string, and the authorization endpoint is `https://auth.claude.com/oauth/authorize`.

With a pushed authorization request (PAR), the portal sends those parameters in the body of a request to `https://auth.claude.com/v1/oauth/par`. That endpoint returns a `request_uri`, and the portal puts that value in the authorization URL.

So the PAR address doesn't replace the authorization endpoint; it is an earlier step. If the portal picks the standard route, it sends no `request_uri`.